**Q: We've had the ai-governance-legal plugin set up for a while, and I'm curious where vendor-ai-review gets our positions from. What does it read before it looks at a contract?**

The vendor-ai-review skill in anthropics/claude-for-legal tells Claude to start with the team's practice profile:

```
~/.claude/plugins/config/claude-for-legal/ai-governance-legal/CLAUDE.md
```

Claude is told to confirm that the vendor governance positions in that file are populated. It reads two headings there, `## Vendor AI governance` and `## AI policy commitments`. The skill gives a reason for the second: vendor terms can't be consistent with a use restriction in the team's own policy if the team agreed to something different. Reading the policy commitments alongside the vendor positions lets the review catch that mismatch.